# Case study: averages and tails in a delegated browsing agent

Agent runs on the Claude Platform do not all cost the same. A long cost tail means that a few runs cost far more than a typical one. Anthropic examined whether delegation shortens that tail, using BrowseComp, a benchmark for browsing agents.

**Setup.** The delegated configuration was a Claude Fable 5 orchestrator, a model that assigns subtasks, paired with one Claude Sonnet 5 worker. The baseline was Claude Fable 5 alone. Ten reliably solved problems were used, with 50 delegated runs and 70 solo runs.

| Cost per run | Orchestrator with worker | Claude Fable 5 alone |
| --- | --- | --- |
| Average | $6.45 USD | $11.99 USD |
| 90th percentile | $12 USD | $33 USD |
| Most expensive run | $42 USD | $84 USD |

**Reading the table.** Delegation roughly halved the average and brought the 90th percentile to about a third. The maximum fell by half, and the $84 USD solo run was wrong besides being expensive. Claude Fable 5 alone was right in 68 of its 70 runs.

**Limits.** The delegated numbers carry a measurement band of about 20%. The ten problems were chosen because the delegated configuration was right in all 5 of its runs on each and Claude Fable 5 alone was right in both archived runs. The delegated runs in the table are those same runs, and only the solo model was run again.

**Harder problems.** The advantage reversed on the full BrowseComp set. There Claude Fable 5 by itself needed 22% to 30% less money to reach the accuracy of the orchestrator configuration measured on that set.

To apply the result, record cost per run for your own agent and inspect the 90th percentile and the maximum as well as the mean. The measured saving applies to routine work with a long tail.